**How to point tools at your configuration inside an srt sandbox on Windows**

In the Windows alpha of the Anthropic Sandbox Runtime (srt), a sandboxed process runs with its own `USERPROFILE`, `HOME`, `APPDATA`, `LOCALAPPDATA`, `TEMP` and `TMP`, where tools write their caches. The profile read grant makes parts of your real profile readable (never writable; writes go only where `filesystem.allowWrite` says), but tools do not look there unprompted.

1. **Ask the library for the variables.**

   ```
   windowsProfileReadEnv(getWindowsProfileReadStatus({ srtWin }), yourEnv)
   ```

   It returns variables only for files that exist: `NPM_CONFIG_USERCONFIG`, `GIT_CONFIG_GLOBAL`, `PIP_CONFIG_FILE`, `MAVEN_ARGS`, `RUSTUP_HOME` and `CARGO_HOME`. `GIT_CONFIG_GLOBAL` needs git 2.32+, replaces both global files, and is omitted when you set it yourself.

2. **Pass the ones you want.** The library sets none of them. Add your chosen variables to the command's environment.

3. **Check Maven.** For Maven 3.9+, `MAVEN_ARGS` holds `-s <settings.xml> -Dsettings.security=<settings-security.xml>`, with no quotes, because `mvn` expands it unquoted. Paths containing whitespace or characters the launchers treat specially are written with their 8.3 names. When no clean 8.3 name exists, the variable is withheld, and `srt-win profile status` gives the reason under `env_withheld`. Older Maven needs `-s` on the command line.

4. **Handle NuGet by hand.** No variable names its user file. Pass `--configfile`, or keep a `NuGet.Config` in or above the project.

5. **Handle Gradle by hand.** No variable names `gradle.properties`, and `GRADLE_USER_HOME` would relocate the caches as well. Supply properties as `ORG_GRADLE_PROJECT_<name>` or with `-P`.